**I'm new to the admin side of the Claude API and keep seeing "spend limit" in the organization endpoints. Is that just one overall budget number for the whole company?**

It is more specific than that. In the Claude API's beta organization endpoints, a spend limit is a configured cap on metered spend for one scope and one period, represented by the `BetaSpendLimit` object. The scope says what the cap applies to, and the period says what span of time it covers.

For instance, the example response of the Get Spend Limit endpoint (`GET /v1/organizations/spend_limits/{spend_limit_id}`) shows a limit whose scope is one user and whose `period` is `"daily"`. That object is a daily cap on a single user's metered spend.